**Can I cap adaptive thinking by adding `budget_tokens` next to it?**

*I figured every option in Claude's `thinking` object could be mixed with every type.*

They can't be mixed freely. In the Messages API, `budget_tokens` belongs to `"enabled"`, the deprecated extended thinking type, and it is required there. Each type has its own companions:

| `type` | Other fields |
| --- | --- |
| `"adaptive"` | `display`, `block_binding` |
| `"enabled"` | `budget_tokens` (required), `display`, `block_binding` |
| `"disabled"` | None |
| `"between_tools"` | None |

`display` chooses which text the thinking blocks hold. `block_binding` is a piece of preserved thinking, and you need the `thinking-binding-controls-2026-08-01` beta before using it. If your goal is a hard limit on output, set `max_tokens`, which covers thinking and text together.